Tool use, search & retrieval, chaining prompts and empirical performance evaluations are not given numbered chapters in Anthropic's course on prompting Claude with Amazon Bedrock. The course collects these four more advanced methods in an appendix placed after Chapter 9. In the Prompt Engineering Interactive Tutorial - Bedrock Edition, that appendix is titled "Beyond Standard Prompting."